The chief of staff at an architecture firm must write design principles for bringing AI helpers into project teams. She worries about scattered information, unclear authorship and lessons that vanish when a chat ends.

Arnab Bose, Asana's Chief Product Officer, set out principles for these concerns in Anthropic's September 29, 2026 article on how Asana builds human-agent teams with Claude. "Humanity thrives when teams can work together effortlessly, and today every team is part human, part agent," he said. He named three things that Asana designs for:

- One shared context that both humans and agents can work from.
- A distinct identity for every agent, so its contributions and access can be audited.
- A durable record of what agents can learn, "so the team's knowledge compounds instead of evaporating."